**Memo to the product team: what users will notice after the switch to Claude Fable 5**

Our document assistant is moving from Claude Opus 4.8 to Claude Fable 5. Three effects matter for the interface.

**The work products.** Enterprise workflows are an area where Claude Fable 5 improves on Claude Opus 4.8. It follows instructions, stays in scope, and delivers professional-grade documents, slides, spreadsheets, and financial analysis. Users can also hand it a complex request with several threads and ask it to work out the next steps, which it does well.

**The wait.** Longer turns are the default, and they are one of the largest shifts that teams meet with Claude Fable 5. At higher effort settings (effort trades off intelligence, latency, and cost), an individual request on a hard task can continue for many minutes. This happens most when the task calls for gathering context, building something, and verifying the result. Before we migrate, design needs to revise the user-facing progress indicators, and engineering needs to adjust streaming and client timeouts.

**The planning.** On an ambiguous task, Claude Fable 5 can overplan. We will add this instruction to our prompt to prevent it:

```text
When you have enough information to act, act. Do not re-derive facts already established in the conversation, re-litigate a decision the user has already made, or narrate options you will not pursue in user-facing messages. If you are weighing a choice, give a recommendation, not an exhaustive survey. This does not apply to thinking blocks.
```

The last sentence exempts thinking blocks from the instruction.